`environment.id()` returns the identifier of a Claude Managed Agents (beta) environment in the Anthropic Java SDK. It is called on the object that `client.beta().environments().create(...)` hands back, here held in a variable named `environment`. Identifiers of Managed Agents environments begin with the prefix `env_`, as the comment in this line indicates.

```java
System.out.println("Environment ID: " + environment.id()); // env_...
```